Swapping guest names for `GUEST_1` and venues for `VENUE` is the first thing a wedding-planning app's developer does to some recorded sessions. The recordings are supposed to show why Claude Haiku 5.5 loses its earlier reasoning about seating.

The substitutions spoil the test. Haiku 5.5 has preserved thinking: each `thinking` block's `signature` records the system prompt, tools and messages that preceded it, and the Claude API requires a match on replay. The check compares the bytes of the conversation, so a capture cannot be redacted without breaking the measurement.

A usable capture is therefore the conversation as the end users had it, unredacted. The developer returns to the original recordings and protects them through handling: stored outside the repository or ignored by version control, never committed, processed on a machine that may hold that data, and deleted when the work is done.